Three fresh API keys later, a developer's single-page crossword clue helper still fails, although the same key works from a terminal script. Each call from the web page gets a 401 whose message starts:

```
CORS requests are not allowed for this Organization
```

New keys can't help, because this particular Claude API 401 has nothing to do with the credential. Browsers add an `Origin` header to the request, and a setting on the organization or workspace blocks requests sent directly from a browser.

Adjusting the page's request code is also a dead end, since no change to the browser request fixes the error. The solution is to move the call. The developer adds a route on their own back end, has the page send the crossword clue to that route, and lets the server make the Claude API request and return the answer to the page.